`message.JSON.ExtraFields` is a `map[string]respjson.Field` in the Anthropic Go SDK, used for Claude API response properties that the response struct doesn't define. You index it with the property's name and call `Raw()` on the entry to get that property's raw JSON as a string. In this snippet, `message` stands for a response struct such as the result of `client.Messages.New()`, and `my_field` stands for the property you want:

```go
raw := message.JSON.ExtraFields["my_field"].Raw()
fmt.Println(raw)
```